Existing MCP elicitation requests, in which tools ask users for information on demand, stay valid without any pre-filled values, because a server is free to leave them out. A server that does provide one has to respect the field's type, so a NumberSchema field takes a number rather than a string. Both rules, optionality for full backward compatibility and type matching, apply to the `default` field under the Model Context Protocol proposal SEP-1034, dated 2025-07-22 and preserved in Final status as a record of the accepted design.